**Raw HTTP to the Admin API: `x-api-key` or `authorization`?**

*I'm calling Anthropic's organization endpoints without an SDK. I always thought Bearer was reserved for OAuth tokens.*

Either header works for an API key, so Bearer is not OAuth-only:

```
x-api-key: sk-ant-admin...
```

```
authorization: Bearer sk-ant-admin...
```

Anthropic's own clients use the second form in the SDK and `ant` CLI releases that send API version `2026-10-21`: they put the API key in `authorization: Bearer`.

The header doesn't change the kind of credential, though. An API key sent as Bearer is still an API key, and the Admin API endpoints for service accounts, federation issuers and federation rules reject API keys. Those require an `org:admin` OAuth token.